**Worked example: will last night's dump load? A rehearsal on Kubernetes**

Priya runs self-hosted Claude Managed Agents on Kubernetes and wants to know that an encrypted backup loads before she relies on it. She has the dump, its backup key, and `age` version 1.4.0 or later for decryption.

She opens the server values file and looks for `migrate.database.url`. It isn't set, so she falls back to `database.url`. That connection string names the database, `agents`, and the role, `agents_owner`. She copies it without the password, since the load command will prompt for it, and edits the certificate path to point at a copy on her own machine.

Connected to the `postgres` database as a database administrator, she creates the target:

```sql
CREATE DATABASE agents_restored OWNER agents_owner;
```

Next she changes the database in the connection string to `agents_restored` and loads the backup, substituting her own file paths:

```bash
age -d -i cma-backup.agekey cma_server-<old-version>.dump.age \
  | PGSSLMODE=require pg_restore -d '<connection-string-for-restored-database>' --no-owner --exit-on-error
```

The load reports an error. Priya notices that her `pg_restore` has a different major version from the database server, and the two must match. She installs the matching version, runs `DROP DATABASE agents_restored;`, and repeats both the create and the load. This time there is no error.

A colleague proposes starting a spare server on `agents_restored` for a deeper check. Priya declines. That server would run the backup's unfinished turns again and call the inference provider and MCP servers, and in a deployment that uses the Files API it could delete stored files too.

She finishes as the administrator with `DROP DATABASE agents_restored;`.